Before starting deep debugging on a Zoom Meeting SDK Web Component View integration, a developer can work through a short set of preflight checks. Anthropic's knowledge-work-plugins repository on GitHub carries such a list inside the Zoom plugin for Claude (`partner-built/zoom-plugin`). Including it is a recommended operational convention, not a requirement of the skill, whose entry file remains `SKILL.md`. The document is titled "Meeting SDK Web Component View 5-Minute Preflight Runbook".